**I've always planned around Claude Code's recurring session tasks dying after a week. Is that still the rule?**

Only for older tasks. Recurring session-scoped scheduled tasks expired after 7 days before Claude Code v2.1.330. The limit is now 30 days from creation.

What matters is the version on which the task was created. A fixed-interval loop (a `/loop` with an interval, such as `/loop 5m check the deploy`) or any other recurring task made on a version earlier than v2.1.330 keeps its 7-day limit. If you want such a task to continue, cancel it and recreate it before it expires, or use cloud scheduled tasks or Desktop scheduled tasks.